Administering integrations, invites and mail suppression is the subject of a group of tools in the Claude marketplace plugin for Ambiguous, a workspace for human-AI collaboration. Invites have `admin_invites_list`, `admin_invite_resend` and `admin_invite_delete`. Integrations have `admin_integrations_list`, `admin_integration_update`, `admin_integration_delete` and `admin_integrations_slack_channels`. Mail suppression appears as `admin_mail_suppression_create`. The integration and invite names use a plural form (`integrations`, `invites`) in some tools and a singular form in others.